Usage and cost reports reach Claude Console organizations through a legacy interface that is still supported for them. Claude Enterprise organizations are excluded from it and use an Analytics API key with the beta Usage and Cost Analytics API. A script that requests `/v1/organizations/cost_report` or `/v1/organizations/usage_report/messages` is relying on this older interface, which is named the Usage and Cost API.